Why does a meeting-notes bot need three accumulators? Priya inherited one that glues text pieces into a string, concatenates fragments of tool arguments, and stores token counts as events go by. Each list has had its own bug.

None of that code is needed with `client.messages.stream()` in the Claude API Python SDK. The helper assembles the text, the tool inputs and the usage into the final message, so developers should not collect them from stream events. Events serve the live display, and `get_final_message()` supplies the finished data:

```python
with client.messages.stream(
    model="claude-opus-5-6",
    max_tokens=64000,
    tools=tools,
    messages=messages,
) as stream:
    for text in stream.text_stream:
        print(text, end="", flush=True)
    response = stream.get_final_message()

tool_uses = [b for b in response.content if b.type == "tool_use"]
print(response.usage.output_tokens)
```

Here `tools` and `messages` are the bot's tool definitions and conversation. The lower-level `messages.create(..., stream=True)` differs: it yields raw events and accumulates no final message.